# Annotated requests: three agent bodies for `POST /v1/agents`

Each body below creates an agent in Claude Managed Agents. Only `name` and `model` are required. Written as an object, `model` holds the model `id` along with three optional settings: `effort` (effort level), `speed` (fast mode) and `inference_geo` (the geography that serves model requests).

**A chat helper in fast mode**

```json
{
  "name": "chat-helper",
  "model": {"id": "claude-opus-5-5", "speed": "fast"}
}
```

Fast mode is requested through `speed`, in the object form that also carries `effort`. It is available only on a model that has fast mode, so confirm that before reusing the pattern with another `id`.

**A code analyst with a set effort level**

```json
{
  "name": "code-analyst",
  "model": {"id": "claude-opus-5-6", "effort": "high"}
}
```

Sessions from this agent may override `model`. If such an override names an effort level that its model does not support, the result is a 400 error.

**A report writer with a geography pin**

```json
{
  "name": "report-writer",
  "model": {"id": "claude-opus-5-6", "inference_geo": "global"}
}
```

Notice the nesting. `inference_geo` sits beside `id`, one level down, and never beside `name`. Developers coming from the Messages API know it as a top-level request parameter, but Managed Agents takes it only within `model`. The model must also support geographic inference pinning, because setting the field on one that lacks it returns a 400. The workspace's `allowed_inference_geos` list has to permit `"global"` as well.